The custom-connector skill in Anthropic's Claude for Manufacturing plugin sorts connectors into numbered tiers and lists how each listed tier fails. Before handing a connector over, Claude is to state the specific failure mode for the tier that was built, while the customer is still listening. Claude must also name who fixes it. The skill explains that an ownerless failure mode gets no response until a downstream skill reports something wrong and someone traces the problem back to the connector.